**Two environment errors showed up in our Claude Code project this week: "The project's environment was removed" and "Setup script failed". What's the fix for each?**

Both fixes in Claude Code Projects (public beta) take effect through new threads.

For "The project's environment was removed", open **Project settings > Environment** and choose a different environment. The change applies to new threads.

For "Setup script failed", correct the setup script in the environment. Then ask Claude in the project conversation to run the task in a new thread, which is what makes the script run again.